**Recipe: a low-effort Claude Haiku 5.5 request and the status that applies to it**

For simple or speed-sensitive tasks, the `low` level of the effort parameter can significantly reduce response times and costs. Effort controls how many tokens Claude spends on a response. This Python SDK request to the Claude API sorts a short message:

```python
client = anthropic.Anthropic()

response = client.messages.create(
    model="claude-haiku-5-5",
    max_tokens=4096,
    messages=[
        {
            "role": "user",
            "content": "Is this a bug report or a feature request? 'Please add dark mode.'",
        }
    ],
    output_config={"effort": "low"},
)

for block in response.content:
    if block.type == "text":
        print(block.text)
```

**Model choice.** A developer who wants effort on a Haiku model has one option, Claude Haiku 5.5. It is also widely available: each cloud platform's Messages API list for effort includes it, from Amazon Bedrock to Microsoft Foundry (hosted on Azure), and so does the Managed Agents list wherever a platform has one.

**Endpoint.** The data handling status for effort names a single applicable endpoint: `/v1/messages` with `effort`. No other endpoint is given.

**Status.** That usage is HIPAA eligible. It is eligible for zero data retention as well, but conditionally, since restrictions apply to Covered Models. A description of the feature's status should carry both parts: eligible, with restrictions for Covered Models.

**Before shipping.** The impact of an effort level varies by task type, so evaluate `low` on real examples of the messages being sorted.